**Check the clip before the transcoder touches it**

A podcast production suite has Claude generate transition chimes as FLAC files, then converts them to MP3 for editors. The team wants a "supplied by Claude" badge, but its check on the MP3 versions finds no origin data.

On the Claude API, supported audio from the code execution tool's sandbox carries a C2PA Content Credential, a signed manifest in the metadata, when downloaded through the Files API. Any C2PA-compatible tool can inspect it; the open-source c2patool command-line utility is one option. The credential does not survive everything, though: format conversion, re-encoding, screenshots, and metadata-stripping tools all remove it.

The fix is to run the inspection on the original FLAC download, ahead of conversion, and store the outcome. The badge logic also should not treat an absent credential as "not from Claude," because such a file may still have been produced with Claude.